An IT administrator is running an Enterprise trial. A developer reports that trying to manage credits for working past the plan limit in Claude Code produces only an error:

```text
Unknown command: /usage-credits
```

The likely cause is the installed version. In three kinds of organization, `/usage-credits` requires Claude Code v2.1.248 or later: self-serve Enterprise organizations, Enterprise trials, and Enterprise organizations billed through AWS Marketplace. Earlier versions reject the command with exactly that message. The administrator should have the developer move to v2.1.248 or newer and run it again. The developer must also be signed in with a claude.ai subscription through `/login`, because the command isn't available with API key authentication, and it can be missing if the organization can't turn on usage credits.